**Fullscreen rendering: mouse support in Claude Code suggestion lists**

Fullscreen rendering, one of Claude Code's renderers alongside the classic renderer, makes two suggestion lists respond to the mouse. These are the `/` list of commands and the `@` list of file suggestions. Hovering the pointer over a row highlights it, and clicking the row accepts that suggestion. Running `/tui` with no argument tells you which renderer is active.